**Do batch jobs and live calls treat stale Claude Fable 5.2 thinking blocks the same way?**

Their defaults differ. Editing the system prompt, tools, or an earlier message invalidates the thinking blocks after the edit. The Message Batches API drops those blocks, while the Messages API rejects the request. To get the dropping behavior on the Messages API too, use this beta setting with the `thinking-binding-controls-2026-08-01` header:

```text
thinking.block_binding.prefix_mismatch_behavior = "drop_block"
```

Measure output tokens on your own tasks before you depend on it. In Anthropic's testing, Claude Fable 5.2 thought again and produced more output tokens when its earlier thinking was dropped on every turn.